A client that sees a stopped agent in Claude Managed Agents cannot learn the cause from the session status alone. Reaching the budget cap, needing a `user.custom_tool_result`, needing a `user.tool_confirmation` and simply awaiting the next `user.message` all show up as `idle`. The detail about why work halted is carried by a separate value attached to that status, `stop_reason`.